Halfway through a layout fix, freelance developer Noor sees a question in her terminal about letting Claude work her Mac's screen. She juggles several projects and wants to know how far each answer reaches before picking one.

The question, **Turn on computer use?**, comes from the Claude Code CLI, and computer use is the feature that lets Claude open apps, click and type on macOS. **Turn on** allows it across all her projects, apart from any in which she has disabled it in `/mcp`, and she then grants the macOS permissions. **Not now** leaves the matter open, so Claude Code can ask again later. **Turn off** ends the question in every project until she enables computer use in `/mcp` herself. If she is undecided today, **Not now** is the answer that keeps the question available.